When Claude needs to look something up in a GIS Cloud account, it can draw on `get_feature` for a feature, `get_form` for a form, `get_bookmark` for a bookmark and `get_datasource` for a datasource. Attribute statistics come from `get_attribute_stats`, and the current user from `get_current_user`. These six read tools are among those offered by the GIS Cloud MCP server, as listed on the GIS Cloud plugin page in the Claude marketplace.